**Decision guide: how long should a Claude async tool loop wait?**

An async tool loop on the Claude Messages API runs slow tools in the background and sends their final output later as late results. Several clocks govern it. Anthropic's Python tutorial picks these values:

```python
client = anthropic.Anthropic(max_retries=10)
MAX_WAIT_SECONDS = 600
MAX_IDLE_SECONDS = 1800
wait_tool = {"type": "wait_20261101", "name": "wait", "max_wait_seconds": MAX_WAIT_SECONDS}
```

**How long may one wait last?** `MAX_WAIT_SECONDS` caps how long the loop holds a call to the `wait` tool unanswered. The value 600 is the program's own choice, and you can set another.

**How long after Claude ends its turn?** `MAX_IDLE_SECONDS` is how long the loop waits for a running call to finish once the turn has ended. The 1800 is likewise a choice of the program. Make this limit longer than your slowest tool takes, because the loop ends if no call finishes within it.

**How long may the work itself run?** Put a time limit on slow work so that no call runs forever. Verify too that the cleanup at the end of the loop can stop the work, child processes included.

**How long an outage must the work survive?** Ten SDK retries typically span under a minute, and more if the API specifies a wait. Once the last one fails, or when the SDK doesn't retry an error at all, the loop ends and running work is stopped. If that is acceptable, change nothing. If the work must continue past that point, catch overload and connection errors yourself and repeat the request while calls are running, with a delay between attempts and a limit on them.

**Can the user write mid-run?** If so, a message from the user should cut the waiting short, both during a held wait call and after Claude has ended its turn.